Users of an agent built on the Claude API wait while the model thinks and calls tools, and brief updates during that time change how long the wait feels. Some models write short notes on their progress between one tool call and the next, though not every model does. To stream those notes to an agent UI, the developer selects them through the `display` field on the thinking configuration.